**Q: Finance wants an Excel valuation of a SaaS company that follows our own discounted cash flow approach. How would I set that up with the Claude API?**

Combine two Agent Skills. First upload your discounted cash flow (DCF) analysis as a custom Skill, then list it beside Anthropic's Excel Skill, `xlsx`, in a single request. Both need the code execution tool. In the Python SDK:

```python
from anthropic.lib import files_from_dir

client = anthropic.Anthropic()

dcf_skill = client.skills.create(files=files_from_dir("/path/to/dcf_skill"))
dcf_skill_id = dcf_skill.id

response = client.messages.create(
    model="claude-opus-5-6",
    max_tokens=4096,
    container={
        "skills": [
            {"type": "anthropic", "skill_id": "xlsx", "version": "latest"},
            {"type": "custom", "skill_id": dcf_skill_id, "version": "latest"},
        ]
    },
    messages=[
        {"role": "user", "content": "Build a DCF valuation model for a SaaS company"}
    ],
    tools=[{"type": "code_execution_20250825", "name": "code_execution"}],
)
```

For production, replace `"latest"` with pinned versions.